Product designer Felix has Claude answering comments on a shared artifact by itself, and the same Claude Code conversation has a monitor running. He presses `←` to tuck the conversation away before a meeting and is asked `Background this session?`

Both activities trigger that dialog, which is part of backgrounding a session into agent view (in research preview). A running monitor is work that can't move to the background session. For such work, the dialog names what Claude Code would stop and, separately, counts the tasks that carry over. The automatic replies to comments on the artifact also stop if he backgrounds anyway.

Since reviewers are still commenting, Felix runs `/tasks` to see everything that's running and chooses `Stay`, which lets the work finish first. Had he no further need of the monitor or the replies, he could confirm and background the session anyway.